A testing team has an agent that clicks through its desktop accounting software to check each release. The agent ran on Claude Opus 5. With the model ID changed to `claude-opus-5-6`, its first request fails with a 400 error that begins:

```text
'claude-opus-5-6' does not support tool types:
```

The agent relies on computer use, the Claude Platform feature for operating a computer interface, and it still declares `computer_20251124`. Claude Opus 5.6 supports computer use through the `computer_toolset_20260801` toolset. Any earlier version, `computer_20251124` and `computer_20250124` among them, gets a 400 error. On the Claude API, the message opens with the text above and names the rejected type, which tells the team which entry to replace.

The fix is to declare `computer_toolset_20260801` with no `name` or display dimensions, drop the earlier version's beta header, and update the agent loop for the toolset.